The comparison horizon is a limitation of cache diagnostics, the Claude Messages API feature that finds where a request diverged from the previous one. In very long conversations where the only change sits deep in the message list, the divergence may lie beyond that horizon. The response might then give `unavailable` as the `cache_miss_reason` type instead of a precise location. The request itself is still processed normally.